Claude models older than 4.6 get thinking through an explicit token budget rather than adaptive thinking. A valid budget is 1024 or more and stays strictly below `maxTokens`, so with `maxTokens` at 16000 a budget of 16000 is too large. In the Claude Java SDK, the number is passed to `budgetTokens` on the `ThinkingConfigEnabled` builder:

```java
// 1024 <= N < maxTokens
.thinking(ThinkingConfigEnabled.builder().budgetTokens(N).build())
```